For Inference hooks, Anthropic is the caller. It sends an HTTPS `POST` to the endpoint of the AI security server, which the Claude Enterprise organization or its security vendor operates, and waits for a verdict. For the Compliance API the roles are reversed: your organization is the caller, and Anthropic's API responds. A hooks integration therefore receives requests from Anthropic, and a Compliance API integration sends requests to Anthropic.